`user_message_uuid`, the field that names the user message a reply belongs to, changed its placement in version 0.3.265 of the Claude Agent SDK for TypeScript. Before that version it was set on one reply frame per turn. The change set it on the first reply after each change of the message the turn is answering. A turn that moves from answering one message to answering another can therefore carry the field on more than one reply.